**Offering ZDR to end customers? Plan before you link**

Companies that give their end customers zero data retention (ZDR) while using Claude through a cloud platform should talk to their Anthropic account team early, to plan how traffic will be separated. That planning precedes any link. Every company, with or without ZDR, also needs to be sure which organization will hold its user profiles, because a cloud account or project linked to that organization is something you can't unlink yourself.